**Besides keyword research and brand tracking, what else is in the Ahrefs plugin's tool list for Claude? I thought I saw something for projects.**

You did. The Ahrefs plugin in the Claude marketplace lists five management tools, three of which have "project" in the name: `management-projects`, `management-project-keywords` and `management-project-competitors`. The other two in that group are `management-keyword-list-keywords` and `management-locations`. Four further tools sit outside the Brand Radar, Keywords Explorer and management groups. They are `batch-analysis`, `doc`, and a pair of public crawler tools, `public-crawler-ips` and `public-crawler-ip-ranges`. The listing gives these tools by name only, under a plugin described as "SEO & AI search analytics".